Computing b_30 exactly is out of reach when b_{n+1} = P(b_n) and P is a polynomial of degree at least 2, because the terms grow doubly-exponentially. The workable route is modular from the first step: reduce to ℤ/2^m, or ℤ/p^m, and show b_n ≡ r_n (mod 2^m) through induction on n. The solver heuristics file of the math-olympiad plugin in Anthropic's claude-plugins-official repository flags this as a recurrence-specific trap.